A game developer set up a check meant to run whenever Claude Code saves a file, typed `"write"` as the tool it should apply to, and now wants to understand how tool selection works, including how to catch every delete action from connected servers.

The field in question is the hook's `matcher`, which selects tools by name. The hook-development skill in Anthropic's plugin-dev toolkit notes that matchers are case-sensitive, so the developer needs `"Write"` with a capital W. Four forms are available. An exact match names one tool, pipes join several, an asterisk is the wildcard for all tools, and a regex pattern covers a family of names:

```json
"matcher": "Write"
"matcher": "Read|Write|Edit"
"matcher": "*"
"matcher": "mcp__.*__delete.*"
```

The last line matches all MCP delete tools, MCP being the Model Context Protocol used for server integration. That regex answers the second question.